Someone pasted the tunnel's secret token into a team chat at an esports tournament platform, and the developer on duty wants it replaced before the evening matches. The deployment was copied from the Docker Compose example.

MCP tunnels on Claude Platform (research preview) let the setup component rotate the token. The trigger is the `--token-version` flag of `setup init`. It is a change-detection string: when a re-run sees a value that differs from the previous one, it rotates the tunnel token. The flag has no default, but the Compose example and the Helm chart both pass `1` initially, so this deployment started at `1` and a different string is needed:

```bash
docker compose run --rm setup init --api-url "$API_URL" --output dir:/path --token-version 2
```

Keeping the same `--output` matters, because a tunnel ID already stored there is reused on re-runs.